An example prompt for exploring an uploaded CSV in the Claude app (web or desktop at claude.ai) reads:

"Show me what this data is telling me. I'm looking for the strongest relationships in here. Can you give me a correlation matrix and let me click into any pair to see the scatter? Flag anything that surprises you. Don't hold back on making this readable; I'm presenting this to a committee."

In response, Claude builds a clickable grid of every variable pair, opens scatter plots on demand, and flags findings worth a closer look.